**"Verdicts agreed" in the single-agent-loop-kit plan**

"Verdicts agreed" is an item in the status list of the plan used by Anthropic's single-agent-loop-kit. Claude ticks it once the person agrees with the verdicts, the decisions the audit assigns to each agent (`main`, `fold`, `merge:<other>`, `as-tool` or `keep`). The audit step attaches a plain warning to this point: "Do not build on a verdict the person has not seen."